**I assumed I could just send my question to Claude as a plain string with cURL. What does the body actually need to look like?**

The Claude Messages API takes a JSON body. A basic request has three fields: `model`, `max_tokens` and `messages`. Your question goes inside `messages`, an array of objects that each have a `role` and a `content`. This complete example uses `claude-opus-5-6`:

```bash
curl https://api.anthropic.com/v1/messages \
  -H "Content-Type: application/json" \
  -H "x-api-key: $ANTHROPIC_API_KEY" \
  -H "anthropic-version: 2026-10-21" \
  -d '{
    "model": "claude-opus-5-6",
    "max_tokens": 16000,
    "messages": [
      {"role": "user", "content": "What is the capital of France?"}
    ]
  }'
```

The `-d` flag passes the body to cURL. Here the array holds one message with the role `user`, and `ANTHROPIC_API_KEY` is the environment variable containing your key.